**Q: So when the single-agent-loop-kit support-desk plan folds subagents, everything in their prompts gets thrown out?**

A: Not everything. The plan from the example's `as-tool` run, audited 2026-10-09, marks three sets of rules as worth carrying over as they are. One is the date format in `shipping.md:6`, which writes dates as "October 3". Another is the diagnostics guidance in `diagnostics.md:3-5`: ERR lines matter, WARN lines are informational, the answer is five sentences, and no log lines are pasted. The third is the allowed return reasons in `returns.md:18-19`, which the plan says would be better as an enum on the `create_return` tool.